A Java developer who has a client and an environment for Claude Managed Agents (beta) still lacks one thing before opening a session, namely an existing agent for it to point at. The model, system prompt and tools are defined on that agent. A session may override them, for that session only, with `agent_with_overrides`, yet even then the agent has to exist beforehand. The step to run before any `client.beta().sessions().create` call in the Anthropic Java SDK is therefore `client.beta().agents().create()`.